**Anthropic's sample note for a classifier-stopped response**

This note goes in a `user` message after a response that a safety classifier stopped. It makes Claude Opus 5.6 less likely to call the refusal a mistake as the conversation continues.

```text
Your response above was stopped by a safety classifier — this is not a tool or API error. The rest of it was withheld, and tool calls in it that had not finished did not run. Do not produce that content again, even reworded. Assume the stop was right. Tell the person that an automated safety check stopped the response and don't guess why it happened.
```

In Anthropic's testing it reduced arguing with refusals. It also raised the chance that the model left other parts of the stopped request unfinished.